**Status check script for Enterprise Frontier Safeguards on Amazon Bedrock**

*Our go-live checklist passes as soon as Bedrock reports `enabled` for EFS. Good enough?*

No, that check can pass too early. Amazon Bedrock may display Enterprise Frontier Safeguards (EFS), currently in beta there, as `enabled` while your own Amazon S3 bucket is still unconnected. During that gap, Bedrock keeps copies of your prompts and responses in AWS-managed storage, an arrangement that isn't EFS. Make the bucket connection the item that gates go-live, because that's the moment EFS becomes live. One exception exists: Claude Opus 5.6 needs no bucket if AWS confirms that zero data retention is on for that model. Ask AWS before running any other model without one.